A company's agreement with Anthropic is what makes access available, and that agreement includes terms such as the Service Specific Terms, the Commercial Terms of Service, and the Internal use only terms. This holds on Claude Platform, Claude Platform on AWS, and Claude Models on Google Cloud (Anthropic managed). The offering provided this way is still in beta, and its name is Enterprise Frontier Safeguards (EFS).